**Where is the prompting advice for a particular Claude model?**

*I've written prompts for Claude for a couple of years and assume Anthropic's prompting guide is generic beginner material. Now I'm moving to Claude Opus 5.6. Is there anything that treats models individually?*

Anthropic's guide, titled Prompting best practices, is broader than you assume. It holds two kinds of material: general prompting guidance and model-specific guidance. That makes it relevant to an experienced prompt writer who is switching models, as well as to someone writing a first prompt.

For your move to Claude Opus 5.6, start there for prompting questions. The move itself is a separate topic, and Anthropic's Migration guides are the resource for going from an older Claude model to a newer one.